**Decision guide: how much of Claude Managed Agents should you host?**

Claude Managed Agents is Anthropic's beta agent harness, and "self-hosted" has two meanings within it. Work through three options.

**Option 1: host nothing.** Every session, meaning a running agent instance, executes inside an environment, which is the configuration for where sessions run. One type of environment is the Anthropic-managed cloud sandbox. It is secure and offers preinstalled packages and network access. Choose it when you have no reason to place execution on your own machines.

**Option 2: host the sandbox.** The other type of environment is a self-hosted sandbox on your own infrastructure. This option exists for compliance or data-residency requirements that call for execution on infrastructure you control.

**Option 3: host the service.** Self-hosted Claude Managed Agents goes further and runs the whole Managed Agents service on your infrastructure.

| You operate | Name |
| --- | --- |
| Neither part | Cloud sandbox |
| The execution sandbox | Self-hosted sandbox |
| The entire service | Self-hosted Claude Managed Agents |

**How data retention bears on the choice.** Managed Agents is not eligible for Zero Data Retention (ZDR). Sessions are stateful resources, and their transcripts persist until you delete them. The single exception is self-hosted Managed Agents under Legacy ZDR, where you store the data yourself. That exception names the self-hosted service of option 3, so keep it distinct from the self-hosted sandbox of option 2 when you plan.